A ticket lands from a pantry coordinator whose check-in screen is behaving in a way nobody on the support desk has seen before, and the engineers are busy elsewhere. The technician wants to narrow down where the fault lives before escalating. Mid-Ohio Food Collective's technical support team handles that kind of moment with Claude chat, according to Anthropic's case study of the organization. When something unusual breaks, they ask Claude to look through the codebase of FreshTrak, the Food Collective's platform used at some 2,500 pantries, soup kitchens, shelters and food banks, for the likely cause. The case study says this gets the support staff to the source of an issue faster. One member of that same support team, working with Claude Tag in Slack, also put a first pull request into production.